A pastoral care assistant handles two kinds of records all week: the sign-up forms that members fill in and the notes that staff keep after visits. He wants to know whether a Claude connection to the church's data names tools for either. The Planning Center listing in the Claude marketplace includes both kinds. Four tool names refer to forms:

```
people_forms
people_form_fields
people_form_submissions
people_form_submissions_create
```

Three refer to notes:

```
people_notes
people_note_categories
people_notes_create
```

In each set, one name ends in `_create`. He connects Planning Center to Claude with his own account to interact with this ministry data through natural conversation, and Claude only sees what his Planning Center permissions allow.